A colleague sent Tomasz two certificate files to install on the team's runners, and he wants proof that they are the right ones.

For Claude Code's self-hosted Agent Proxy (public beta), the files are `interception-ca.crt` and `serving-ca.crt`, the certificates of the proxy's two certificate authorities (CAs). Both go into each self-hosted runner's system CA bundle, with a single certificate in each file.

The proof is a fingerprint comparison. Tomasz runs this command once per CA file on the proxy's machine, then again in a container started from the runner image:

```bash
openssl x509 -noout -fingerprint -sha256 -in interception-ca.crt
```

For CAs that the setup's CA script made, the two outputs should match. A TLS terminator's CA, which replaces the serving CA when a terminator fronts the proxy, is handled differently: he compares it with the fingerprint supplied by that CA's owner.